**If I cut the client down to `basic`, how do agents ever get MCP scopes?**

*Stripping the list feels like I'm breaking something.*

The removal is only the first half. On the Keycloak client for a self-hosted Claude Managed Agents deployment, the **Client scopes** tab is cleared of everything except `basic`. Check the list's second page, because `roles` and `web-origins` are there and must go too. Also open the dedicated scope and turn off **Full scope allowed**.

The second half happens when you add scopes. For each scope of the MCP server, you create a client scope with its own role and attach it to this same client as optional. The finished list contains `basic` plus those optional entries.